**Translating a Python Managed Agents script to TypeScript**

A script for Claude Managed Agents (beta) keeps its method names when it moves from the Python SDK to the TypeScript SDK. A call such as `client.beta.sessions.create` or `client.beta.agents.update` is named identically on both sides. Watch the lines that list or retrieve deployment runs, though: the resource name there changes from snake case to camel case, so Python's `deployment_runs.*` becomes TypeScript's `deploymentRuns.*`.

```python
client.beta.deployment_runs.retrieve  # Python
```

```typescript
client.beta.deploymentRuns.retrieve  // TypeScript
```